**Registering several bundle IDs for App Attest**

*I have a few bundle IDs. Does each need its own registration in the Claude Console, and what does the form ask for?*

One app integration can hold up to 32 bundle IDs. For App Attest with Claude for Foundation Models (the beta Swift package for OS 27), an organization admin opens the App integrations page at `platform.claude.com/keys/app-integrations` and clicks **Create app integration**. The form asks for a name, the workspace to bill, your Apple Developer Team ID and one or more bundle IDs. Afterward, the integration's **Overview** tab shows a client ID beginning with `clid_`, which goes into your code:

```swift
ClaudeLanguageModel(name: .sonnet5, auth: .appAttest(clientID: "clid_..."))
```

Group bundle IDs with care, since revoking an integration is permanent and affects all of them.